**Notes for maintainers of gateways and frameworks: supporting Claude Opus 5.6**

If you maintain a library or gateway that shapes Claude requests according to the model ID, your users depend on a release that recognizes Claude Opus 5.6. Without one, the tool might turn the ID away or send settings that the model rejects. These are the identifiers and platform quirks to handle.

**The plain ID.** The Claude API, Claude Platform on AWS, and both forms of Claude Models on Google Cloud (Anthropic managed and Google managed) use `claude-opus-5-6`. Don't write matching logic that waits for a date on the end or for an alias. The ID is fixed, has no date suffix, and has no separate alias.

**The prefixed ID.** On Amazon Bedrock, the `bedrock-runtime` endpoint (the `InvokeModel` and `Converse` APIs) uses `global.anthropic.claude-opus-5-6`. The `global` part permits AWS to route requests worldwide. Users who keep requests in one geography need that geography's prefix, and they must check that Claude Opus 5.6 takes it, because it might not.

**The user-chosen name.** Microsoft Foundry lists `claude-opus-5-6`, but the value sent as the model ID is the name of the Claude Opus 5.6 deployment that the user creates. The model is hosted only on Anthropic. A user leaving an Azure-hosted deployment of Claude Opus 5.5, 5 or 4.8, or Claude Sonnet 5, 5.5 or 5.6, changes where prompts are processed.

**The endpoint type.** Google managed regional endpoints don't serve Claude Opus 5.6. Users arriving from Claude Opus 4.6, 4.5 or 4.1 need a global or multi-region endpoint.

**Your own SDK dependency.** The constant for the model is in the latest SDK version. Crossing a major SDK version also means migrating to API version `2026-10-21`.